The recommended contract redlining prompt for Claude Cowork, used with a working folder that holds the MSA and the team's contract playbook, reads:

```
Review this MSA clause by clause against our contract playbook. For each clause, mark it green, yellow, or red against our standard, explain why in one or two sentences, and where it's yellow or red draft the redline and the rationale for opposing counsel.
```

It requests a color rating and a short explanation for every clause, and a redline with rationale for the yellow and red ones. The prompt works without the Commercial Legal plugin.